**Q: My app answers questions about events from late 2025. Claude Sonnet 4.6 was trained on data into 2026, so it should know that period well, shouldn't it?**

Don't assume so. Claude Sonnet 4.6 has two separate dates. Its training data cutoff is January 2026, but its reliable knowledge cutoff is August 2025. The reliable knowledge cutoff is the date through which the model's knowledge is most extensive and reliable, and late 2025 falls after it.

So late 2025 lies within the training data range of Claude Sonnet 4.6 yet outside the range where its knowledge is at its most dependable. Use August 2025 as your planning date. For comparison, Claude Sonnet 5.6, the current Sonnet model, has a reliable knowledge cutoff of October 2026.